A maintenance window killed Arjun's long refactoring job midway. He picks the session up again the next morning and expects Claude to carry on where it stopped, but the half-done request isn't continued.

The job was a `claude -p` run of Claude Code, stopped with SIGTERM. That signal leaves the turn in progress unfinished, with no result recorded. When the session is resumed, Claude Code leaves the interrupted turn as it is, and the next prompt drives the conversation. By default, then, Arjun has to say what he wants done next.

To have Claude Code continue the interrupted turn on resume instead, he sets this environment variable:

```bash
CLAUDE_CODE_RESUME_INTERRUPTED_TURN=1
```